**Q: `$.ui.place` stopped adding rows in a long conversation. No exception thrown. Claude Code mod. Ideas?**

You have probably reached the cap on placed rows. One mod can have at most 500 rows from `$.ui.place` in a conversation at one time. At the limit, a call with a new `id` doesn't reject. It resolves to this value:

```js
{ isPlaced: false, reason: 'a plugin holds at most 500 placed rows' }
```

That is why no error handler fired. Check `isPlaced` on the resolved value after each call, and read `reason` when it's `false`. The limit is counted for each mod, and it covers the rows that the mod has in the conversation at that moment.